Three ways of reaching Claude on AWS are on the table for an escape-room booking service: Claude Platform on AWS, Amazon Bedrock and Amazon Bedrock (bedrock-runtime). Today the service writes hint text with Messages API requests. Next season it may add a puzzle-design agent on Managed Agents. The developer wants slow calls to be visible in the monitoring tool the team already uses.

OpenTelemetry tracing provides that visibility. It is a vendor-neutral standard supported by most observability platforms, and it breaks each request into steps called spans.

For hint text alone, any of the three works, since each supports OpenTelemetry for the Messages API on all models. The agent narrows the choice. Among the AWS options, only Claude Platform on AWS also lists Managed Agents, again on all models; neither Amazon Bedrock option has an entry for it. If tracing the agent matters, Claude Platform on AWS covers both workloads.